**Customer use** is the correct Verification Portal answer for an organization that has both internal and customer uses when getting Enterprise Frontier Safeguards (in beta on Claude Platform). The portal can then create a separate **Internal use** organization or link an existing one. In both cases it links the two organizations, and the link can't be undone. Afterward, move internal traffic to the Internal use organization.